**Interview round: per-session configuration in Claude Managed Agents, with model answers**

**Q1. A team shares one stored agent. How does a single session run with different skills?**
It is created with `agent_with_overrides`, the `agent` form that replaces parts of the configuration for one session. For `skills`, `model` and `system`, creation is the only opportunity. `tools` and `mcp_servers` are more flexible: they can be overridden at creation or changed afterwards with `sessions.update()` while the session is `idle`.

**Q2. Halfway through, the team wants a different model, or a different `inference_geo` pin. What are the options inside that session?**
There are none. The agent's model configuration, which includes the `inference_geo` pin, holds for the session's lifetime. The team needs a new session.

**Q3. If overrides change the configuration, how do you know which agent a session came from?**
The `agent` object in the response shows the overridden values, but its `id` and `version` continue to identify the base agent. Overrides neither modify that agent nor add a version to it.

**Q4. The session is multiagent. The coordinator's roster has a `{type: "self"}` entry and a reviewer agent referenced by ID. Who gets a `model` override?**
The coordinator gets it, and so do its `{type: "self"}` copies. The reviewer does not, because roster agents referenced by ID always use their own as-created configuration.

**Q5. What does a `model` override do to the agent's `inference_geo` pin at creation?**
The override replaces the `model` object in full. An `inference_geo` inside it is applied, and leaving it out clears the agent's pin so that the session follows the workspace's default inference geo.